**`block.input.get("subtasks", [])` feeds the Workflow handler**

`block.input.get("subtasks", [])` pulls the task list from a call to `Workflow`, the custom fan-out tool in Anthropic's Python orchestration mode example for the Claude API, and falls back to an empty list when the key is absent. `run_workflow` cleans it with `normalize_subtasks`, which accepts an actual array, a string holding a JSON array, or newline-separated lines. With no non-empty string left, the tool result is "Workflow error: no usable subtasks were provided." and is marked as an error.

```python
case "Workflow":
    output, is_error = run_workflow(self.model, block.input.get("subtasks", []))
```